While setting up Claude Code's PR Steward, you click **Add** on the **Claude Ship** page and the GitHub repository you want isn't listed. Go to https://claude.ai/admin-settings/source-control, which is **Organization settings > Git providers**. From there, your GitHub organization needs the Claude GitHub App installed, with that repository included. The app is at https://github.com/apps/claude.